**Memo to the network team: hostnames in a Claude Platform OAuth integration**

Our integration with Claude Platform OAuth sends requests to two hosts, and a third hostname shows up in callback URLs. This memo explains each one.

**`auth.claude.com`** serves all four OAuth endpoints:

- `https://auth.claude.com/oauth/authorize`, the approval page that the customer's browser opens.
- `https://auth.claude.com/v1/oauth/par`, where the back end posts a pushed authorization request (PAR).
- `https://auth.claude.com/v1/oauth/token`, where the back end exchanges an authorization code.
- `https://auth.claude.com/v1/oauth/revoke`, the revocation endpoint.

**`api.anthropic.com`** is the Claude API. User profile calls go to `https://api.anthropic.com`, and so do the requests that bill a customer.

**`identity.anthropic.com`** appears as a value rather than as one of the endpoints above. After a person approves, the browser is redirected to our `redirect_uri` with three query parameters: `code`, `state` and `iss`. The expected `iss` is `https://identity.anthropic.com/users`. A reviewer who sees that it differs from the endpoints' host should not treat the difference as a fault. Our callback handler confirms that `iss` is present with exactly that value and that `state` equals the one we sent, and then it takes `code` to the token endpoint.

**Expect revisions.** Claude Platform OAuth is a Beta Service, meaning prerelease software, and its endpoints, parameters and behavior can change while the beta runs. It might not be suitable for production use. Access falls under our agreement with Anthropic (for example, the Commercial Terms of Service) and the Service Specific Terms. Please keep these URLs in configuration that we can update.